The developer of a recipe-scaling app has a shared request builder that always switches the model's reasoning off. It worked on Opus 4.8 through the Claude API. On Fable 5.1 each request now fails with a 400, and dropping the effort level changes nothing.

This line in the builder is responsible:

```
thinking: {type: "disabled"}
```

Fable 5, 5.1 and 5.2 and Mythos 5, 5.1 and 5.2 reject an explicit disabled setting at any effort level, which is why lowering effort did not clear the error. Opus 4.8 and Opus 4.7 accept the setting, so the problem stayed hidden until the model changed. For the Fable and Mythos models, the builder should leave the `thinking` parameter out of the request entirely.